In `limited` mode, the `networking` setting of a Claude Managed Agents (beta) cloud environment confines the sandbox to the hosts listed in `allowed_hosts`. Two flags widen that access when set to `true`: `allow_package_managers` and `allow_mcp_servers`. If you set none of these three fields, the sandbox is allowed no hosts. Resources attached to the session are unaffected, so its files, memory stores and GitHub repositories can still be used.